Workflow and Integrations are the last two sections in the profile map that `/ip-legal:customize` shows, a skill of the ip-legal plugin in Anthropic's claude-for-legal repository. Workflow covers matter workspaces (matter IDs and family IDs), the docket feed and the invention intake form. Integrations covers the status of the patent docket system, trademark office connectors, Slack and document storage, along with their fallbacks.